A machine learning engineer has to pick a language model for agents that will act on real customer requests, and she wants a selection method that still works when new models arrive. Zendesk's approach for its custom agents offers a pattern. The team of Abhinay Kathuria, Director of AI/ML at Zendesk, tested models from Anthropic and other providers on the testing system used across Zendesk products. The system scores each model on 15 metrics, using agents like the ones Zendesk customers actually write. The team runs it again whenever a new model comes out. Accuracy matters a lot in these tests because the agents act on real customer requests. Zendesk chose Claude Sonnet 4.6.